Demos posted by product managers were one way knowledge of a new AI tool spread at HubSpot. The company's Slack channel for PMs' AI experiments filled up with examples of each person's "Cowork brain" setup and the workflows being run, once Claude Cowork had been rolled out. "The learning was contagious," said Kolin Koehl, who leads Service Hub as GM and is Sr. Director of Product Management. In Anthropic's Q&A, Koehl went further than calling Cowork a PM tool and described it as "a new way to get product work done."